**Q: If I step away while Claude Code is showing the Fable usage-credits prompt mid-session, does it time out?**

Ordinarily it waits until you answer. Four kinds of session are exceptions, and in them the prompt can close at the deadline set by `dialogExpiry`, which is five minutes by default:

- sessions with Remote Control connected
- split-pane teammate sessions
- background sessions
- sessions in an Agent SDK application, such as VS Code

So in a Claude Code terminal session that fits none of those categories, the prompt asking whether to continue on Fable with usage credits will still be open when you get back. In a background session or VS Code, it may have closed.